**Q: I read a Slack workspace with `include_inherited` turned on, and the source of its reply mode came back as `default`. That's expected when nothing is stored, right?**

Yes. In the Anthropic Terraform provider's `anthropic_beta_claude_tag_slack_workspace` data source, `sources.reply_mode` names the settings level that `reply_mode` comes from. That level is the channel when the channel stores a reply mode. With `include_inherited=true` and no stored mode, it is `default`.

The reply mode describes how Claude takes part in a channel. Only a channel stores one, and no settings level passes one on, so `settings.reply_mode` is always null on a workspace.

```hcl
data "anthropic_beta_claude_tag_slack_workspace" "main" {
  id                = "slws_..."
  include_inherited = true
}
```